**What a database restore discards**

A database restore on a self-hosted Claude Managed Agents server loses every pause request and forced stop that is newer than the backup. As a result, agents can work again. For example, if the backup was taken in the morning and an agent was paused that afternoon, restoring the morning backup drops the afternoon pause.